A tax adviser's client wants sales matched to its most expensive purchases so that realized losses are as large as possible. Another client records write-downs on its crypto holdings. Both keep their books in TRES Finance.

The tres-cost-basis skill in the TRES Finance plugin for Claude Code describes strategies for each case. A strategy decides which lots, the batches in which an asset was acquired, are disposed of first.

MAX_LOSSES disposes of the highest-cost lots first, maximizing realized losses, and the skill notes it is useful for tax-loss harvesting. That fits the first client. Its opposite, MAX_GAINS, disposes of the lowest-cost lots first, maximizing realized gains.

FIFO_IMPAIRMENT suits the second client. It is FIFO (first-in, first-out, where the earliest lots go first) with impairment accounting support, for organizations using impairment write-downs. These three sit beside FIFO, LIFO and AVG among the six available strategies.